**Troubleshooting: a server gets a 401 that mentions CORS**

**Symptom.** A back end calls the Claude API and receives a 401 `authentication_error`. The message begins:

```
CORS requests are not allowed for this Organization
```

**What the error means.** The API returns this error even though the credential is valid, so replacing the key doesn't address it. The API has treated the call as a cross-origin (CORS) request from a browser, and an organization or workspace setting blocks such requests. Legacy zero data retention (Legacy ZDR) and HIPAA readiness are among the settings that do so.

**Fixes that won't work.** Adding `anthropic-dangerous-direct-browser-access: true`, the header that direct browser requests need, doesn't lift the block. The Claude Console has no setting that overrides it either.

**Why a server would be affected.** The block reaches only requests that include an `Origin` header, and the same is true of the rule requiring the browser-access header. Browsers add `Origin`, while server-side HTTP clients normally leave it out. A back end that relays a browser's request unchanged carries the browser's `Origin` header along, and the Claude API then regards the request as coming from a browser.

**Fix.** Inspect the outgoing request for an `Origin` header. If the back end passes on requests that start in a browser, change it to create a new request to the Claude API instead of forwarding the one it received. A request with no `Origin` header falls outside both the header rule and the block.